Claude Fable 5 was used by a Base44 product manager who wanted to bring native mobile app building inside Base44, the vibe-coding platform. After roughly two and a half hours, he had a working environment that was about 90% of what the team needed to move to production. Anthropic's July 2026 customer story cited this as an example of such work extending beyond the engineering team.